**Our drawing PDFs have the rev letter right in the file name. I assume the quote skill just reads it from there?**

No. The `supplier-quote-request` skill in Claude for Manufacturing instructs Claude to take a drawing's revision from the title block on the drawing and not from the filename. Its reference file says bluntly, "Filenames lie." It illustrates the point with a name like this one:

```
4471-B-RevC-final-v2.pdf
```

A filename of that kind tells you what somebody typed, whereas the title block tells you what the drawing actually is. So even when your files carry a revision letter in their names, the skill's check on the drawing file relies on the title block. That is one of four revision checks, alongside the document library, the ERP item master and open orders.